An indie developer named Kofi has a listener that records receipts as they arrive, and he would like a chart to be shown rather than a line of text. He worries that this means rewriting what all his listeners return.

It doesn't. For the email-agent demo in anthropics/claude-agent-sdk-demos, the UI State and Components Specification adds one optional field to the TypeScript `ListenerResult` type: `components?: ComponentInstance[]`, intended for a listener that wants to notify the user visually. Components are React components that render persistent UI state in the chat interface. The existing fields (`executed`, `reason`, `actions`) stay as they are.

```typescript
return {
  executed: true,
  reason: 'Tracked a receipt',
  components: [{
    instanceId: `comp_${Date.now()}`,
    componentId: 'spending_chart',
    stateId: 'financial_dashboard'
  }]
};
```

Here `instanceId` identifies this render, `componentId` names the component template, and `stateId` picks the state to bind to.